**Q: I keep seeing `properties` on both Notion pages and data sources, and the contents look slightly different. What's the distinction?**

One describes the schema and the other holds the values. The Notion API reference in the notion-api skill of Anthropic's claude-tag-plugins repository explains that a database is a container, and each of its data sources owns a schema and rows. A data source's `properties` maps each property name to `{id, type, <type>: {config}}`, the property's configuration. A page's `properties` maps each name to `{id, type, <type>: <value>}`, the value for that page; a number property's value looks like `{number: 42}`. In both maps the key is the property's name. Filters, which you send to `POST /data_sources/{id}/query`, are keyed by property name and type.